The triage-nda skill, part of Anthropic's legal plugin in the knowledge-work-plugins repository on GitHub, tells Claude to test the return-and-destruction clause of a non-disclosure agreement (NDA) on four points. The obligation should be triggered on termination or upon request. It should cover returning or destroying confidential information and all copies. It should allow retention of copies required by law, regulation, or internal compliance or backup policies. Any certification should be reasonable: the skill accepts a certification of destruction but regards a sworn affidavit as onerous.